**A stdio probe that times out or returns an unrecognized error**

If an MCP (Model Context Protocol) client sends `server/discover` over stdio and the result is a timeout or an error that is not a recognized modern one, the server is treated as legacy, meaning revision `2025-11-25` or earlier. The next step is to start a session with the `initialize` handshake, and the connection works. Only a client that supports those handshake-based revisions alongside `2026-07-28` and later can take this path. MCP's term for such a client is dual-era.